Lena maintains her company's shared Claude skills and has three questions: how company-wide skills are used, how one particular skill is doing, and what one pilot user has tried. The `filter[]` parameter of the Claude API's beta endpoint `GET /v1/organizations/analytics/skills` covers all three with `dimension:value` entries.

For the first, `share_status` takes `organization`, `private` or `public`. For the second, `skill_name` matches case-insensitively, so she needn't recall the capitalization. For the third, `user_id` takes a tagged user id of the form `user_...`, as emitted in responses.

```
filter[]=share_status:organization
filter[]=skill_name:invoice-check
filter[]=user_id:user_...
```

Sent in one request, these entries combine as AND because the dimensions differ, so Lena sends each separately. The endpoint requires a Claude Enterprise plan and an API key with the `read:analytics` scope.